Students using a history-tutoring site stare at a spinner until each long explanation is finished. The developer wants words to appear on screen while Claude is still writing.

Streaming in the Claude Messages API does this. Setting `"stream": true` when creating a Message delivers the response incrementally over server-sent events (SSE):

```json
{
  "model": "claude-opus-5-6",
  "max_tokens": 1024,
  "stream": true,
  "messages": [{"role": "user", "content": "Hello"}]
}
```

Every event has two parts, a named event type and associated JSON data. A piece of text from Claude Opus 5.6 arrives like this:

```sse
event: content_block_delta
data: {"type": "content_block_delta", "index": 0, "delta": {"type": "text_delta", "text": "Hello"}}
```

The tutoring site reads the events in turn and shows each text fragment as it comes in.